**Read permissions for EFS Transcripts and Safety Cases**

`s3:GetObject`, `s3:ListBucket`, and `kms:Decrypt` let your team read Transcripts and Safety Cases in a customer-owned Amazon S3 bucket for Enterprise Frontier Safeguards (EFS, in beta). Add them to your own users' IAM policies:

- `s3:GetObject` under `transcripts/`, `review-cases/`, `review-responses/`, `review-summaries/`, and `review-notices/`
- `s3:ListBucket` on the bucket, with an `s3:prefix` condition limiting it to those prefixes
- `kms:Decrypt` on the bucket's key

Don't grant S3 access to any other prefix. Nothing that the setup file creates needs to change.